**We show Claude's tool inputs live in our agent UI and care about every bit of delay. I assumed ordinary streaming was already as fast as it gets.**

There is a lower-latency option called fine-grained tool streaming. When Claude streams a tool call through the Messages API, the tool's input arrives as JSON fragments in `input_json_delta` deltas, each carrying a `partial_json` string. Fine-grained tool streaming sends that tool input JSON without server-side buffering, which is what lowers the latency. For an interface that renders arguments as they're produced, it is the feature to look at. Plan for interruptions separately: a tool use block cut off by a broken stream cannot be partially recovered, and an interrupted stream with strict tools should be discarded and the request sent again.